**Q: I came across a Code with Claude session about "self-improving prompts" from a company called Metaview. Never heard of them. What do they do?**

Metaview works on recruiting. In the Code with Claude session titled "How Metaview built self-improving prompts for application review," the company describes its role this way: "we help recruiters sift through thousands of resumes a day." Application review is the subject named in the session's title, and the daily volume of resumes is the setting for the system that Metaview presents there. The figure of thousands of resumes a day is Metaview's own description of its work. The session's page on claude.com offers a recording to watch.